`client.beta.memory_stores.memory_versions` is the Python SDK namespace that exposes history in Claude Managed Agents memory stores (public beta). A memory is a text file in a store, and each mutation of it adds an immutable version. Those versions keep accumulating for the lifetime of the parent memory. The namespace is needed because `memories.retrieve` returns only the current head, meaning the latest state, and never an earlier one.

```python
# current head
mem = client.beta.memory_stores.memories.retrieve(memory_id, memory_store_id=store.id)

# history
for v in client.beta.memory_stores.memory_versions.list(store.id, memory_id=mem.id):
    print(f"{v.id}: {v.operation}")
```